The sole maintainer of a dog-walking marketplace, written in Ruby with a small TypeScript dashboard, hears that each of an agent's built-in tools now has its own settings type. She blocks out an afternoon to rewrite her plain hashes.

She can keep the afternoon. Typed SDKs for Claude Managed Agents do model each `configs` entry of `agent_toolset_20260401` as a member of a union, with eight members discriminated by `type`, one per built-in tool; `BetaManagedAgentsBashToolConfigParams` is the one for `bash`. In Python, TypeScript and Ruby, though, dicts and hashes holding just `name`, `enabled` and `permission_policy` are unchanged. An entry of this shape stays valid:

```json
{ "name": "bash", "enabled": true, "permission_policy": { "type": "always_ask" } }
```

The rewrite falls on Go, Java, C# and PHP code written when all tools shared one config type.